`xlsx`, Anthropic's pre-built Excel Agent Skill, can be paired with a custom DCF analysis Skill to produce a financial model through the Claude Messages API. Upload the custom Skill first to obtain its ID. One request then lists both Skills in `container` and enables the code execution tool, which Skills require. In the Python SDK:

```python
client = anthropic.Anthropic()

dcf_skill_id = "skill_01AbCdEfGhIjKlMnOpQrStUv"  # from the Skill create response

response = client.messages.create(
    model="claude-opus-5-6",
    max_tokens=4096,
    container={
        "skills": [
            {"type": "anthropic", "skill_id": "xlsx", "version": "latest"},
            {"type": "custom", "skill_id": dcf_skill_id, "version": "latest"},
        ]
    },
    messages=[
        {"role": "user", "content": "Build a DCF valuation model for a SaaS company"}
    ],
    tools=[{"type": "code_execution_20250825", "name": "code_execution"}],
)
```